**A short shell script that prints session cost**

A university lab manager, Oskar, looks after Macs and Linux workstations running Claude Desktop on third-party (3P). He wants researchers to see a running cost above the message box, and to see nothing when no figure is available.

The status line does this: Claude Desktop 4.4212.0 or later runs the program named in `sessionStatusLine` and shows the first line it prints. This script works on macOS and Linux:

```sh
#!/bin/sh
# Prints, for example: Session cost (estimate): $1.24
LC_ALL=C
export LC_ALL
cost=$(sed -n 's/.*"total_cost_usd":\([0-9.]*\).*/\1/p')
[ -n "$cost" ] || exit 0
printf 'Session cost (estimate): $%.2f\n' "$cost"
```

The `sed` command pulls the number from the JSON on standard input. While `cost` is missing, the script exits without output, so no line shows. Oskar also turns on `inferenceModelPricingEnabled`, because the estimate is sent only while it is on and the session has an estimate.